**Q: I thought Claude Code could only read inside my project folder, but in auto mode it opened a file elsewhere on my disk without asking. Can I prevent that?**

That's the default behavior. In auto mode, the permission mode where a classifier model reviews actions in your place, Claude reads files outside your working directories with no prompt. Files on network paths are the exception to that default.

To restrict it, set `permissions.blockReadsOutsideWorkingDirectories` to `true`. With that setting on, Claude's file tools refuse to read anything outside your working directories.